**Q: Honestly, the part I always fall behind on is writing things up after a client meeting. Does Claude for Financial Advisors do anything about that?**

Meeting follow-up is one of the workflows in Anthropic's Claude for Financial Advisors plugin. Claude turns the client meeting into three outputs: a note for your CRM (customer relationship management system), the follow-ups you committed to, and the opportunities it heard. You approve once, and Claude then writes what you approved to the CRM. Anthropic presents this as a way to log the follow-up before your next meeting begins.